Two organization admins are stuck at the same stage. One, at a clinical trial recruitment service, sees the button for patient-data protections in the Claude Console but can't click it. The other, at a prosthetics fitting company, sees no such option at all.

Both want HIPAA readiness for the Claude API, enabled from the **HIPAA compliance** card, and each symptom has its own contact. When the **Enable** button is disabled, the admin contacts Anthropic support or the account team.

A missing card has two cases. If the company confirmed that the organization doesn't process protected health information (PHI), the Console hides the card, and PHI workloads need a separate organization. If the card is missing for another reason, the admin contacts the Anthropic sales team at `https://claude.com/contact-sales`. Anthropic then executes the Business Associate Agreement (BAA) and enables HIPAA readiness for the organization.